A clinic administrator updating the office's training notes wants a full list of what the plugin offers, and finds two names in an old document that no longer seem current. Claude for Law School Clinics has 13 skills: cold-start-interview, build-guide, ramp, client-intake, draft, memo, research-start, status, client-letter, supervisor-review-queue, deadlines, client-comms-log and semester-handoff. They run from the professor's setup, through intake, drafting and deadline tracking, to end-of-semester offboarding. The two older names are deprecated skills that now redirect. `form-generation` redirects to `/draft`, the first-draft command. `plain-language-letters` redirects to `/client-letter`, for routine correspondence, plus `/status client`, the client-facing case summary. The administrator can replace the old names in the notes with those commands.